**Q: My understanding is that an update to a Bedrock agent that leaves out the effort setting keeps the level it already had, as long as the model isn't changing. Have I got that right for the Anthropic Terraform provider?**

Yes, with one more condition. For the `anthropic_beta_bedrock_agent` resource, a Managed Agents agent on Amazon Bedrock, an agent update that omits `model.effort` keeps the stored effort level when the update sends the stored model ID and the model still accepts that level. Effort is the setting for how hard Claude works on each inference call.

As an example, take an agent stored with the model ID `us.anthropic.claude-sonnet-5-5` and an effort level. An update that sends `us.anthropic.claude-sonnet-5-5` again with no `effort` leaves the stored level in place, provided that model still accepts it.